The single agent loop kit (GitHub repository anthropics/single-agent-loop-kit) helps move a multi-agent system toward one agent loop, and its steps hand off to existing Claude Code commands instead of rebuilding them. Two of those commands concern evals and tuning. `/claude-api build-eval` is used for building or extending the eval in step 1, the baseline step that scores the system as it is today. `/claude-api hillclimb` is used for tuning a skill or tool description when a fold comes up short. A fold, in the kit's terms, turns a subagent into a skill and tools in the main agent.